Dozens of review runs pile up each week at a solar-panel monitoring company, and the developer wants each run to carry a readable label and begin with the right code already in place.

In Claude Managed Agents, a run is a session, started from an agent and an environment that already exist. The Python SDK's `client.beta.sessions.create` accepts `title`, which names the session, and `resources`, which lists what gets mounted into it.

```python
import os

session = client.beta.sessions.create(
    agent={"type": "agent", "id": agent.id, "version": agent.version},
    environment_id=environment.id,
    async_tools={"type": "enabled"},
    title="Code review session",
    resources=[
        {
            "type": "github_repository",
            "url": "https://github.com/owner/repo",
            "mount_path": "/workspace/repo",
            "authorization_token": os.environ["GITHUB_TOKEN"],
            "checkout": {"type": "branch", "name": "main"},
        }
    ],
)
```

Here `agent` and `environment` are the objects returned earlier by `client.beta.agents.create` and `client.beta.environments.create`. The model, system prompt and tools are set on the agent object. The shorter form `agent=agent.id` is also accepted.